**`content`: store all of it, even what isn't printed**

`content` holds the blocks of a Claude Messages API response, and thinking blocks can be among them. For that reason an async tool loop adds each response's complete `content` to `messages` rather than the text alone. The sample Python async loop stores it that way. Its display is narrower than its storage: only `text` blocks are printed, so text that arrives as a `thinking` block never reaches the user.